A junior engineer has audio working in his Windows meeting app and now has to add chat. He fears he must learn an entirely new way of doing things.

The zoom-meeting-sdk-windows skill, in the Zoom plugin of Anthropic's knowledge-work-plugins repository, says that the Zoom Meeting SDK for Windows follows a universal 3-step pattern for every feature. `[Feature]` is a placeholder for the feature's name.

1. Get the controller, which is a singleton (one shared instance):

```cpp
meetingService->Get[Feature]Controller()
```

2. Implement an event listener:

```cpp
class MyListener : public I[Feature]Event { ... }
```

3. Register the listener, then call the controller's methods:

```cpp
controller->SetEvent(listener)
```

Because the skill lists both audio and chat among the features that follow this pattern, he repeats the same three steps for chat. The longer explanation is in the skill's `concepts/sdk-architecture-pattern.md`.